**Plugin shows up but none of my skills do**

*First time building a Claude Code plugin. It appears as loaded, yet my skills aren't anywhere. I put `skills/` inside `.claude-plugin/` next to `plugin.json`, since that looked like the plugin's folder.*

That placement is one of the two usual causes. The `skills/` directory belongs at the plugin root, beside `.claude-plugin/`, not within it:

```text
my-plugin/
  .claude-plugin/plugin.json
  skills/
```

The other cause is in the manifest, `plugin.json`: a `skills` entry that points at a file. Each entry has to name a directory that contains a `SKILL.md`.

Move `skills/` up to the plugin root, correct any entry that targets a file, and then run `/reload-plugins` in your Claude Code session to pick up the change.